An on-call engineer spots a typo in a config file under `/workspace` on a machine that runs Claude Code cloud sessions, and fixes it in place. The next session fails, and after that the machine refuses sessions.

She edited a file that the self-hosted runner verifies. The runner executes sessions in a self-hosted environment (public beta, Team and Enterprise plans) and seeds each one from a startup snapshot of the host config directory. With `--host-config-snapshot disk`, the default mode of a flag that requires Claude Code v2.1.271 or later, it copies the snapshot into a runner-owned directory under `--base-dir`, which is `/workspace` by default. At each session start it checks every file against an in-memory digest.

If a file in that copy has been modified, the session fails and the runner refuses sessions until it is restarted. Restarting the runner is her way out.